**Where do I see how full my conversation is in VS Code? I don't see any meter, and I'm worried I'll run out of room.**

The Claude Code VS Code extension has a context indicator in the prompt box that shows how much of the context window you've used, which tells you how full the conversation is. By default it appears once you've used more than half, so its absence in a short conversation is normal.

You don't have to manage the space by hand, because the conversation compacts automatically when it needs room. If you'd like to compact sooner, type this in the prompt box:

```text
/compact
```